**The helper's first request after `stop_reason: "refusal"`**

The SDK thread helper for Claude's message threads (beta) starts a new thread on the turn after a refusal. Its create request contains the conversation as it stood before the refused turn, together with messages that are still staged. A staged message is one given when the helper was created or added with `thread.append(...)` (C#, Go: `thread.Append(...)`; PHP: `$thread->append(...)`). When a staged message is what led to the refusal, take the helper's params, leave that message out, and start a new thread from them.